A team that maintains a mobile banking SDK lets an agent upgrade dependencies, with a person approving certain commands first. The developer collects the approval requests in a list and plans to answer them all once the run finishes. The run never finishes.

Claude Managed Agents expects each answer while the session (one run of the agent) is in progress. Tool-use events on the session's event stream have an `evaluated_permission` value, and `ask` means that the call is paused until the client confirms it. The client must answer every such event with a `user.tool_confirmation` event when the tool-use event arrives.

Saving the requests for later fails because a paused call waits indefinitely, and without async tools it also blocks new messages. The fix is a branch in the event loop that checks for `ask`, puts the request in front of the reviewer immediately, and sends `user.tool_confirmation`.